A direct message (DM) with Claude in Claude Tag keeps the work with you, and that is also its limit. A colleague cannot add what they know, correct Claude's answer, or pick up the task while you are away. Pasting the result into a channel afterward does not fully fix this, because any correction then happens where Claude does not learn from it. Ask in a channel when others need to see or continue the work.